**Archived sessions** is a group at the bottom of both Session history and the sessions list in the Claude Code VS Code extension, where a session is a saved conversation with Claude. By default, sessions move there after 14 days without activity. To find a conversation in it, first turn off any filters, then expand **Archived sessions** in either list.